**Q: Why does Legal Builder Hub care how comfortable I am with tooling, and what are the choices?**

Your answer changes what gets recommended. The Legal Builder Hub cold-start interview offers three levels. A builder writes their own skills. A tinkerer edits what's installed. A just-make-it-work user wants things to work out of the box.

The answer feeds `/legal-builder-hub:related-skills-surfacer`, the command that suggests skills. Builders get the raw registries of community skills and the `/legal-builder-hub:skills-qa` framework, which evaluates a skill against the Legal Skill Design Framework. Just-make-it-work users get a curated, working pack instead. Tooling comfort is the last of the interview's five profile questions.